**Q: We keep `permissions.blockWritesOutsideWorkingDirectories` on in Claude Code, but Claude needs to write to one extra folder. How do I allow only that? And would the same trick work for `~/.claude/settings.json`?**

For an existing directory that contains the path, run this at the Claude Code prompt:

```text
/add-dir <directory>
```

You can instead pass `--add-dir <directory>` when starting Claude Code. To keep the folder writable in every session, list it under `permissions.additionalDirectories` in your user or managed settings.

Adding the directory won't work for `~/.claude/settings.json` or another Claude Code settings file. Once its directory is added with `/add-dir`, Claude Code still refuses the write, this time because the target is a settings file. Edit that file yourself.